Mechanics at a bicycle shop consult a repair assistant about every twenty minutes. Its developer set the Claude API to reuse the long service manual, yet the saved copy has expired by the time the next question arrives.

The cause is the time-to-live (TTL) of prompt caching, the Claude API feature that caches large context to reduce costs. The TTL is how long a cache entry lasts. A block marked `"cache_control": {"type": "ephemeral"}` gets the default of 5 minutes, which is shorter than the shop's gaps. Adding `"ttl": "1h"` sets a 1-hour TTL, as in this Python SDK request:

```python
import anthropic

client = anthropic.Anthropic()
response = client.messages.create(
    model="claude-opus-5-6",
    max_tokens=16000,
    system=[{
        "type": "text",
        "text": "You are an expert on this large document...",
        "cache_control": {"type": "ephemeral", "ttl": "1h"}
    }],
    messages=[{"role": "user", "content": "Summarize the key points"}]
)
```